Monday's task and Friday's task can share one agent definition. Nothing has to be rebuilt for the second run, because the agent's ID is reusable across runs. In Claude Managed Agents (beta), the order is to create the agent (model, system prompt, tools, MCP servers, skills), create the environment (where it runs), and then launch the running instance that points to both. That instance is called a session.